**How to force one tool in the Claude API (Python SDK)**

The `tool_choice` parameter controls how Claude selects among the tools in a request. To make Claude call one particular tool every time, follow these steps.

1. Pick a model that accepts forced `tool_choice`. Claude Haiku 5.5 does. Claude Opus 5.5, Claude Sonnet 5.5 and Claude Fable 5.1 reject it with a 400 error.
2. Pass the `tools` list as usual.
3. Set `type` to `tool` and supply the tool's `name`, which this type requires.
4. Write a real prompt anyway: state the task and wrap the input in XML tags.

```python
from anthropic import Anthropic

client = Anthropic()

tools = [{
    "name": "print_sentiment_scores",
    "description": "Prints the sentiment scores of a given tweet or piece of text.",
    "input_schema": {
        "type": "object",
        "properties": {
            "positive_score": {"type": "number"},
            "negative_score": {"type": "number"},
            "neutral_score": {"type": "number"},
        },
        "required": ["positive_score", "negative_score", "neutral_score"],
    },
}]

def analyze_tweet_sentiment(query):
    prompt = f"""
Analyze the sentiment in the following tweet:
<tweet>{query}</tweet>
"""
    response = client.messages.create(
        model="claude-haiku-5-5",
        max_tokens=4096,
        tools=tools,
        tool_choice={"type": "tool", "name": "print_sentiment_scores"},
        messages=[{"role": "user", "content": prompt}],
    )
    print(response)
```

The response has `stop_reason` set to `tool_use` and contains a `tool_use` block, which carries the tool's `name` and an `input` that Claude fills in itself. In a Claude Cookbook run on `claude-haiku-5-5` that sent the bare tweet "Holy cow, I just made the most incredible meal!" with this tool forced, the block named `print_sentiment_scores` and held `{'positive_score': 0.95, 'negative_score': 0.02, 'neutral_score': 0.03}`. Haiku 5.5 may place thinking blocks ahead of the `tool_use` block, so find the block by its type instead of its position.